Backstory is a plugin listed in the Claude marketplace at claude.com/marketplace/plugins/backstory, where its tagline reads "Get answers on every deal." The plugin connects Claude to a team's deal and account history. According to the listing, that history covers every email, meeting, call, and CRM record, where CRM stands for customer relationship management.